**When citations come up incomplete in a code-free Skill**

Missing citations at the end of an analysis task can be handled by an Agent Skill that has no scripts at all. Its instructions have Claude read all source documents, identify key themes, cross-reference claims while recording which document backs each point, write a structured summary arranged by theme, and finally check each claim against the document it cites. If citations are incomplete at that last stage, Claude goes back to Step 3, cross-referencing claims. Anthropic's five-step version is the research synthesis workflow, tracked with a `Research Progress:` checklist.